# Decision guide: which Claude Safeguards article fits the need?

The Safeguards collection of the Claude Help Center has separate articles for reporting, for protecting minors, and for general user safety. Three questions narrow the choice.

## Is something being reported or requested?

- Content from Claude that a person wants to report, block, or remove belongs with "Report, block, and remove content from Claude".
- A vulnerability belongs with "Public vulnerability reporting".
- A request from law enforcement belongs with "Law Enforcement Requests".

## Are minors involved?

Anthropic publishes four articles on protecting minors. Two are addressed to a particular audience and two to a particular topic.

| Reader or topic | Article |
|---|---|
| An organization that serves minors | "Responsible Use of Anthropic's Models: Guidelines for Organizations Serving Minors" |
| A developer | "Child safety guidance for developers" |
| Detection and reporting of CSAM (child sexual abuse material) | "CSAM Detection and Reporting" |
| Age assurance | "Age assurance on Claude" |

A developer working for an organization that serves minors matches both of the first two rows.

## Is the question about user safety more broadly?

For Anthropic's overall approach, the article is "Our Approach to User Safety". Questions about crisis helplines go to "Crisis Helpline Support in Claude". Someone looking for safeguards tools for the API should open "API Safeguards Tools".

The word "reporting" or "report" occurs in three of these titles, each with a different subject: content from Claude, vulnerabilities, and CSAM.